Members of a running club noticed that their chat bot had begun posting empty messages. The bot copies whatever comes first in Claude's response, and its developer had just switched it from Claude Haiku 4.5 to Claude Haiku 5.5.

A Messages API response from Claude Haiku 5.5 can start with thinking blocks, the content blocks for the model's reasoning, even when the request doesn't set `thinking`. The first block is therefore not reliably the answer. The bot has to select content blocks by their `type` field rather than by position.

By default each thinking block from Claude Haiku 5.5 has an empty `thinking` field and only a `signature`. If the developer wants summarized thinking, as on Claude Haiku 4.5, the request asks for it:

```json
"thinking": {"type": "adaptive", "display": "summarized"}
```